Applicants on Claude Models on Google Cloud (Anthropic managed) or Claude Platform on AWS can't sign in to Anthropic's Verification Portal except through the Console, and they may never receive the decision email. Checking the portal itself covers the second problem. For the first, go to the Console's Grants or Programs page and click **Open Verification Portal**. From there, **Apply** on the **Enterprise Frontier Safeguards** card followed by **Start application** begins the request for this beta program.